**Meeting minutes: finance and infrastructure review of "Claude Models on Google Cloud"**

*Item 1: which product was requested.* The purchase request read "Claude Models on Google Cloud". The infrastructure lead pointed out that this wording, with no parenthetical after it, covers two offerings and so cannot settle the question. One is "Claude Models on Google Cloud (Google managed)", the current documented name for Claude on Vertex AI, which Google operates as part of Google Cloud's Agent Platform. The other is Claude Models on Google Cloud (Anthropic managed), a separate product run by Anthropic. The requester confirmed the second.

*Item 2: an existing workload.* Finance asked whether the analytics team already uses the requested product. Infrastructure reported that it does not. That team's code has a client with `Vertex` in its name (Go code would show `vertex`), its traffic goes to `aiplatform.googleapis.com`, a host containing `aiplatform`, and its permissions are Google's own IAM roles for Vertex AI. All three signs point to Vertex AI.

*Item 3: who provides what.* On the Anthropic-managed offering, Anthropic operates the Claude API while the company's Google Cloud project serves as the entry point. Callers authenticate with Google credentials, Google Cloud IAM (Identity and Access Management) decides who has access, and charges are billed through Google Cloud Marketplace.

*Item 4: first-time setup.* Three pieces must be in place before use, and owners were assigned:
1. Marketplace subscription: finance.
2. The two services that have to be enabled: infrastructure.
3. An Anthropic organization: the requesting team.